Whatever you write in `egress.swap_header_names` replaces its default instead of extending it. On a self-hosted Claude Managed Agents server, this setting names the request headers in which the egress gateway can put a credential's value, and the default is `Authorization`. To permit another header, add its name and keep `Authorization` in the same list. The setting's environment variable is `CMA_EGRESS__SWAP_HEADER_NAMES`, and you set it only with `egress.gateway_enabled: true`.